`call_cost` holds one call's spend in a Python Claude Agent SDK pattern for totaling sequential, independent `query()` calls, which use no `resume` or `continue` option. It is reset to `0.0` per prompt, overwritten whenever a `ResultMessage` has a truthy `total_cost_usd`, and added to `total_spend` after the try/except. The pattern retains the call's last running total, never sums results, and ignores a zeroed crash result. The final figure is a client-side estimate.

```python
from claude_agent_sdk import query, ResultMessage
import asyncio


async def main():
    total_spend = 0.0
    prompts = [
        "Read the files in src/ and summarize the architecture",
        "List all exported functions in src/auth.ts",
    ]

    for prompt in prompts:
        call_cost = 0.0
        try:
            async for message in query(prompt=prompt):
                if isinstance(message, ResultMessage) and message.total_cost_usd:
                    call_cost = message.total_cost_usd
        except Exception as error:
            print(f"Call failed: {error}")
        total_spend += call_cost

    print(f"Total spend: ${total_spend:.4f}")


asyncio.run(main())
```